# Questions from a team running Claude across several accounts

**Our Claude Sonnet 5.5 conversations move between platforms. Which boundary matters for thinking blocks?**

Sonnet 5.5's thinking blocks, the reasoning you send back from earlier turns, work only in the account that produced them or a linked one. On Amazon Bedrock that means your AWS account. For Claude Models on Google Cloud (Google managed), it is your Google Cloud project. Your organization is the account on Microsoft Foundry, the Claude API, Claude Platform on AWS and Claude Models on Google Cloud (Anthropic managed). Outside the boundary, the blocks are dropped, and that drop doesn't fail the request.

**A CI job using the Claude Agent SDK got a 403 error continuing a conversation from another organization. Would changing models help?**

The error can occur on any model, in both the Agent SDK and Claude Code. The job needs a credential from the organization the conversation came from. For a CI job or server, that is the organization's Workload Identity Federation settings. A developer on their own machine signs in to it instead, and one of its Developer API keys covers the case where neither option exists.

**We configured the right credential and still see the 403 error. What next?**

Look for a leftover key or token from another organization and unset it, because it can take priority over the credential you intended. If the originating organization is out of reach, start a new conversation.

**How do we check our request-building code for preserved thinking problems?**

Run `claude update`, then give Claude Code the prompt `/claude-api preserved-thinking-migration` inside that repository. The places to fix are those that modify `system`, `tools` or an earlier message between requests.